Requests from a TypeScript translation plugin for a comics publisher go to a different region than the developer expected. Her shell exports both `AWS_REGION` and `AWS_DEFAULT_REGION`, and her AWS config file names a third value. Workspaces on Claude Platform on AWS are bound to one region, so she needs to know which setting wins.

The beta SDK client looks in this order:

1. The option passed at creation: `awsRegion` in TypeScript and PHP, `aws_region` in Python and Ruby, `AWSRegion` in Go, `.region()` in Java and Rust, `AwsClientOptions.AwsRegion` in C#.
2. `AWS_REGION`.
3. `AWS_DEFAULT_REGION`, in every SDK except Java.
4. The AWS config file, in TypeScript and Rust.

Her `AnthropicAws` client is using `AWS_REGION`, and passing `awsRegion` overrides it. Java differs: it reads the environment only through `AwsBackend.fromEnv()`.